Measurements taken while validating a change on the project's own traffic are the only figures that count as results in Claude API cost optimization. Everything written down earlier, including the upper bound calculated for a lever and the saving anticipated from it, was produced to decide what to try. If a batch change was sized at 10% of the bill, that 10% remains a planning number until a validation pass shows what was actually saved.